# Troubleshooting: two Claude Approvals titles on contributed pull requests

The **Claude Approvals** check on a GitHub pull request states its status in a title, the text next to the check's name. These two titles can come up on pull requests from forks or outside contributors. In both entries, a maintainer is a person with write access to the repository.

## No classifier result counts on this commit

**When it appears:** the pull request comes from a fork, a rule in the policy file uses a classifier (Code Review or a custom one), and no maintainer has vouched for a commit so far.

**Fix:** outside observe mode, where titles start **(observe mode)**, a maintainer vouches. The order matters: read the change first, then post a new comment made up of `@claude approvals rerun` and the full SHA of the latest commit.

```text
@claude approvals rerun <latest commit's full SHA>
```

Add nothing else to that comment. Classifiers can run for the named commit after that, and they are billed.

## Cannot tell who wrote this change

**When it appears:** this title can come up with a rule that uses `"!pr/authors"`, which creates a seat, meaning a place for an approval, that excludes authors.

**Fix:** open the **Claude Approvals** check's summary and follow the steps that it gives.

**Related:** to fill a seat that excludes authors on a pull request from a fork or an outside contributor, a maintainer who isn't a known author of the change can approve.